A firmware company keeps its web code on GitHub, its device code on GitHub Enterprise Server, and one older project on a different git server. Release engineer Sven wants Claude Code cloud tasks on company hosts to work with all three.

Claude Code self-hosted environments (public beta on Team and Enterprise plans, off by default) execute cloud sessions inside the organization's network. Their sessions check out repositories from GitHub or GitHub Enterprise Server, which covers the first two. GitHub has its own authentication options to choose from, and GitHub Enterprise Server has network requirements to meet.

The older project needs a particular way of starting. Sessions started from the terminal with an `--environment` dispatch can also use another git host, subject to the requirements for starting a session that way. Sven should direct work on that repository through `--environment`.